**What each request gets back after a batch ends**

Every Messages request placed in a Claude batch receives its own outcome once the whole batch has finished processing. A batch of a thousand article summaries therefore yields a thousand individual results, each labeled with one of four types. Three labels cover requests that did not succeed: `errored`, `canceled` and `expired`. The remaining label marks a request that went through and includes the message result; in the Message Batches API that label is `succeeded`.